**Grouped by project, so why is `tags` null throughout?**

*I expected each project row from the Usage and Cost Analytics API to bring its tags along automatically. Every row has an ID, yet `tags` is `null`.*

Rows only fill in the dimensions that the request groups by. `tags` stays `null` on all rows unless you group by a tag, and `claude_project_id` likewise stays `null` unless you group by it. Add a tag to the grouping to see its values.

Should values still look missing on every row afterward, check how your code looks them up. Rows show the tag key as it's stored, so reading it under any other spelling finds nothing. These reports by project and project tag are in beta, with the header `analytics-usage-cost-2026-08-24`.